Stalled API stream handling in Claude Code changed in version 2.1.105. A stream that delivers no data for 5 minutes is now aborted, and Claude Code retries the request in non-streaming form. Before this improvement, a stream that had stalled would hang indefinitely, with no abort and retry to end the wait.